**Q: I haven't written an MCP server yet. I'm guessing I can still try out a tunnel with `/create-docker-mcp-tunnel`?**

You can. The upstream step of the mcp-tunnels plugin's `/create-docker-mcp-tunnel` command, which sets up the server behind the tunnel, offers two routes. It scaffolds a verifiable FastMCP sample server, or it wires up an MCP server that you already have. With the upstream in place, the command writes two files: `mcp-proxy.yaml`, the proxy config, and `docker-compose.yaml`, which uses digest-pinned images and includes the cloudflared agent. Someone with no server of their own can take the sample route and still complete the setup.